**Worked example: matching a lecturer's needs to Teaching AI Fluency**

A history lecturer is redesigning a seminar and wants her students to work well with AI. She writes down her concerns and compares each with what the Claude Academy course Teaching AI Fluency teaches about the 4D AI Fluency Framework.

*"Is it meant for someone like me?"* Faculty are one of its three audiences, along with instructional designers and educational leaders. Active teaching or curriculum development responsibilities are recommended, and she has both.

*"I don't know how to present the framework to my group."* She will learn to choose among linear, non-linear, focused, and loop-based approaches and to adapt her choice to her students and context.

*"How do I grade this without being overwhelmed?"* The course shows how to evaluate the 4D competencies, the abilities that the framework covers, through strategies based on outcome, process, and reflection. It also teaches the design of authentic, iterative assignments that build AI Fluency and keep grading manageable.

*"History is not computer science."* One learning goal is to analyze how AI affects curriculum, pedagogy, and assessment in her own discipline. Another is to create discipline-specific applications of the 4Ds together with colleagues, so she plans to involve her department.

*"Can AI help with the redesign itself?"* Participants learn to use AI as a thinking partner to enhance course design, create coherent learning materials, and develop authentic assessments, while modeling responsible AI collaboration for students.

*"I use a different chatbot."* Access to an AI chat tool is recommended for hands-on practice. Claude.ai appears in the examples, and any chatbot will do.